**Starting the background service during an npm self-update on macOS**

During a self-update of Claude Code installed through npm on macOS, there is a window in which npm has put a placeholder where the binary belongs. Claude Code v2.1.257 taught the background service, used for the background sessions shown in agent view (research preview), to hold off until the install completed and not to execute that placeholder. Anyone on an earlier version whose service start fell inside the install window saw it fail with `Error: claude native binary not installed.`